**Q: Our task is a sequence where each step needs the previous result, and it all fits in one context window. Delegating steps to cheaper Claude workers has to cut costs, doesn't it?**

Not for that shape of work. The orchestrator pattern, in which a frontier model plans and delegates to cheaper workers, loses when the job is one dependent chain or fits in a single context. Either condition is enough, and you have both. You would pay for a plan, a handoff and a merge, all of which a single model gets for free.

In every such case that Anthropic measured, the coordinator's model alone at lower effort came out ahead. Keep one model on the Claude API and test lower effort settings.